`askUserQuestionTimeout` is a Claude Code setting that lets an unanswered question auto-continue after idle time. `autoContinueAtUsageLimit` makes Claude Code wait in the open session and continue the task automatically once a claude.ai usage limit resets. Both keys go only in user settings (`~/.claude/settings.json`) or in managed settings that the organization deploys.